Before any new container starts, the edit itself has to be on disk when you update a Claude Enterprise MCP tunnel on Docker Compose without interrupting service. For a settings edit, that means changing the files under `config/` in the deployment directory, unless that was done earlier. If the update involves new images instead, run "Upgrade to a new release" first, because that procedure sets them ahead of time and hands over afterward. This preparation is the step called "Make the change", which opens the no-gap procedure that moves the host to a second Compose project.